"Is a nightly job enough?" A developer at a coworking desk-booking service has cached the public keys that verify agent sign-ins and plans to reload them on a timer and at no other moment.

The timer covers half of what is needed. The sign-ins are workload authorization grants, short-lived JWTs that Claude Managed Agents sends to an OAuth token endpoint (beta, available by request). Anthropic rotates the keys that sign them, so a verifier refreshes its key set on two triggers. One is a regular schedule. The other is any grant whose header carries a `kid` (key ID) that the verifier doesn't recognize.

The developer keeps the timer and adds a branch: on an unknown `kid`, fetch the keys again from the issuer's `jwks_uri` and look for the key there. That fetch happens only after the grant's `iss` has matched a stored customer issuer.